**Q: We'd like 1080p from our Zoom Linux bot, but we can't be sure every SDK version will accept it. How do people handle that without hard-coding one size?**

Try the highest resolution first and step down. The Zoom plugin's Meeting SDK Linux guide uses this approach to adapt to the SDK version: it loops over 1080P, 720P and 360P, calls `setRawDataResolution` on the video renderer for each, and stops at the first one that returns `SDKERR_SUCCESS`.

```cpp
ZoomSDKResolution resolutions[] = {
    ZoomSDKResolution_1080P,
    ZoomSDKResolution_720P,
    ZoomSDKResolution_360P
};

for (auto res : resolutions) {
    SDKError err = video_renderer->setRawDataResolution(res);
    if (err == SDKERR_SUCCESS) {
        std::cout << "Using resolution: " << res << std::endl;
        break;
    }
}
```

`video_renderer` is the `IZoomSDKRenderer*` made with `createRenderer`.